During a co-taught reading block, a special education teacher needs to see quickly how three groups handle the same warm-up differently, and she keeps missing warnings tucked inside paragraphs. Anthropic's `k12-lesson-differentiation` skill, which adapts a lesson into below, at and above proficiency-level tiers, addresses both problems in its density rules. When the Below, At and Above tiers do one phase in different ways, that content sits side by side for comparison, at about 25 words or fewer per tier. It is never written as three multi-sentence paragraphs in a row. An aside that runs longer than one sentence is set apart as its own note instead of being buried in a paragraph. Misconception watch-fors, confer prompts and deployment guidance are the kinds of asides the rule names.